**We already strip the file bytes before logging Inference hooks requests. The rest is just metadata, so it's fine to log, right?**

Not all of it. In a file frame, the request Anthropic sends your AI security server when a file check (beta) covers an upload, three fields can hold personal data: `actor`, `file_name` and `content`. Removing `content` handles one of the three.

The `actor` object describes the member who uploaded the file and can look like this:

```json
{
  "type": "user",
  "id": "user_01AbCdEfGhIjKlMnOpQrStUv",
  "email_address": "alice@example.com",
  "groups": [{ "name": "Finance" }]
}
```

The caller can choose `file_name`, so it may contain personal details too. Keep all three fields out of general-purpose logs. Inference hooks are a Claude Enterprise feature.